Being able to sign in and having a model to use are both account matters that an IT administrator should settle before rolling out Claude Desktop for Claude for Government. The app signs people in to the accounts that the Claude for Government portal uses. For each person, the administrator's test account included, ask the tenant administrators whether a routing rule covers the user and whether the user's seat tier has at least one model enabled.